**The `tools` parameter under the prefix check**

The `tools` parameter is part of the prefix that Claude Platform compares for each thinking block sent back to a model with preserved thinking. Code that adds, removes, or rewords a tool mid-conversation, or that gains tools when an MCP server connects, changes this prefix and fails the prefix check. Such code should stop changing `tools` and should add or remove tools in a system message, a `role: "system"` entry in `messages`.